An MSA Review Project is an example of extending a working NDA review Project in Claude to another high-volume agreement type. Upload the MSA playbook and template, then ask Claude for a separate standards guide following the same structure as the NDA guide, along with project instructions for the new Project. The same approach can be replicated for vendor agreements and employee contracts.